# Worked example: the life of a user profile in the Anthropic Rust SDK

A Rust service needs to create a user profile, change it, obtain an action URL for it and eventually remove it. In the Anthropic Rust SDK (`anthropic-sdk-rust`), methods are reached through resource accessors on the client, every method takes its own params struct, and awaiting the call gives the method's response type. The accessor for this job is `client.user_profiles()`.

```rust
client.user_profiles().create(create_params).await              // UserProfile
client.user_profiles().update(update_params).await              // UserProfile
client.user_profiles().action_urls().create(url_params).await   // UserProfileActionUrl
client.user_profiles().delete(delete_params).await              // DeletedUserProfile
```

The first line passes a `UserProfileCreateParams` and sends `POST /v1/user_profiles`. The second passes a `UserProfileUpdateParams`. An update is also a `POST`, but it goes to `/v1/user_profiles/{user_profile_id}`, the path of one profile.

Line three steps into a nested accessor, `action_urls()`, whose only method is `create`. Here the argument is an `ActionUrlCreateParams`, the request is `POST /v1/user_profiles/{user_profile_id}/action_urls`, and the result is a `UserProfileActionUrl`. Two methods named `create` therefore appear in the example, with different params types and different results.

The last line passes a `UserProfileDeleteParams`, sends `DELETE /v1/user_profiles/{user_profile_id}` and returns `DeletedUserProfile`.

Two read methods complete the accessor. To fetch one profile, the service calls `retrieve(UserProfileRetrieveParams)`, which sends `GET /v1/user_profiles/{user_profile_id}` and returns a `UserProfile`. To list profiles, it calls `list(UserProfileListParams)`, which sends `GET /v1/user_profiles` and returns `Page<UserProfile>`.